A sales forecast that draws on Salesforce and BigQuery and arrives in the format leadership already expects is the output of one weekly Claude Cowork workflow at Anthropic. Anthropic names it after its day of the week: the Friday forecast. It appears alongside a daily briefing and an overnight account-scoring routine in the on-demand webinar "How Anthropic's sales team run their week with Cowork."